**A successful response can hide lost reasoning**

Nothing fails visibly when a multi-customer service pulls a stored conversation from a shared store and sends it through the wrong account. The Messages API call completes, yet the earlier reasoning never reaches the model. This is how the API treats a Claude Haiku 5.5 thinking block sent by an account other than its producer or a linked account: it drops the block first. The remedy is to replay each conversation through the account that produced it.